**Q: Interim analysis methods in the anthropics/healthcare clinical-trial-protocol skill: what does it use for efficacy, futility and safety?**

Each purpose gets its own method in protocol Section 9.4.6.

For efficacy, Anthropic's skill specifies a group sequential design with O'Brien-Fleming or Lan-DeMets alpha spending. Alpha spending divides the significance level among the looks, and overall alpha is maintained at 0.05.

For futility, it uses a conditional power approach, in which the trial stops if conditional power (the chance of eventual success given the data so far) falls below a chosen threshold. The skill gives 20% as an example of that threshold.

For safety, the DSMB (data and safety monitoring board) reviews unblinded data, and no formal boundary is set.